The discernment-nudge skill, published in Anthropic's anthropics/skills repository on GitHub, tells Claude not to add anything after the nudge, the short list of follow-up questions appended to an answer. It singles out a line such as "let me know if you'd like me to dig into any of these" as something to leave off. The reason it gives is brief: "The nudge is the closer."